A team that runs Kubernetes and wants tunnel credentials managed automatically has a matching option for MCP tunnels on Claude Platform (research preview): the Helm deployment. A team with one machine to deploy on has a different option, a hardened setup that supports programmatic access but does not require it, which is the Docker Compose deployment. Both are production successors to the quickstart, whose local stack only proves that Claude can call a private MCP server through a tunnel.